The **Create in AWS** step of the Claude Console's **Connect storage** dialog box supplies the setup file for an Enterprise Frontier Safeguards (EFS) customer-held Amazon S3 bucket. It is the only file your customer should run. The commands in that step already include your organization ID and the customer's user profile ID.